**`${CLAUDE_SKILL_DIR}` and `git-subdir`**

`${CLAUDE_SKILL_DIR}` is a variable that lets a Claude Code skill reference its own directory in its SKILL.md content. `git-subdir` is a plugin source type that points to a subdirectory within a git repo. Both were added in version 2.1.69 of Claude Code, Anthropic's agentic coding tool.